**One call out of a dozen complains about a header**

An internal status board at a furniture manufacturer pulls data from the Claude Compliance API through a small hand-written HTTP helper. After a new tile starts calling the Security posture endpoint, the tile shows a 400 error of type `invalid_request_error` that the other tiles never produced:

```text
anthropic-version: header is required
```

The helper never sends the `anthropic-version` header, which names the API version that a request uses. Only some Compliance API endpoints answer a missing header with this message, and Security posture is one of them, so the gap went unnoticed until now.

Resending the same request will not help. The developer should add `anthropic-version` in the shared helper, set to one of the available API versions, so that every request carries it and not only the call that failed.